**Events in a Managed Agents session with an Outcome**

In Claude Managed Agents (beta), an Outcome attaches a rubric to a session. A writer agent produces an artifact, and a separate grader agent evaluates it after each writer turn. Three event types let an application reconstruct this cycle. The field names below are those seen in the Anthropic Python SDK, where each event is an object `ev`.

*Tool calls.* While the agent works, each call to a tool arrives as an `agent.tool_use` event. The field `ev.name` identifies the tool, for example `web_search`, `web_fetch` or `write`, and `ev.input` holds what was passed to it. A `write` call exposes the target file as `ev.input["file_path"]` and the text written as `ev.input["content"]`.

*Start of grading.* The event `span.outcome_evaluation_start` is the boundary between writing and checking. When it appears, a draft or revision is complete and the grader has started on the artifact.

*End of grading.* The event `span.outcome_evaluation_end` closes the pass. It carries two fields: `result`, which is the grader's verdict, and `explanation`, which is the grader's written feedback.

The verdict decides whether another cycle follows:

| `result` | Terminal? |
|---|---|
| `needs_revision` | No. The writer revises and the loop continues. |
| `satisfied` | Yes |
| `max_iterations_reached` | Yes |
| `failed` | Yes |
| `interrupted` | Yes |

Four values end the loop, and `satisfied` is the one among them that reports a pass. A session that needs one revision therefore shows tool calls, a start event, an end event with `needs_revision`, further tool calls, a second start event, and an end event with a terminal value.